Incognito chats on Claude Team and Enterprise plans are included in organizational data exports. These exports are available to account Owners. An incognito chat is a temporary conversation that isn't saved to the user's chat history or to Claude's memory, but its absence from the user's history doesn't keep it out of the organization's export.